`wstringToUtf8` is a helper in the Zoom plugin's Windows Meeting SDK captions example that turns the SDK's wide strings into UTF-8 by hand, one `wchar_t` at a time. Values below 0x80 produce one byte, values below 0x800 produce two, and all remaining values produce three.

```cpp
for (wchar_t wchar : wstr) {
    if (wchar < 0x80) {
        utf8Str += static_cast<char>(wchar);
    } else if (wchar < 0x800) {
        utf8Str += static_cast<char>(0xC0 | ((wchar >> 6) & 0x1F));
        utf8Str += static_cast<char>(0x80 | (wchar & 0x3F));
    } else {
        utf8Str += static_cast<char>(0xE0 | ((wchar >> 12) & 0x0F));
        utf8Str += static_cast<char>(0x80 | ((wchar >> 6) & 0x3F));
        utf8Str += static_cast<char>(0x80 | (wchar & 0x3F));
    }
}
```